Six failures can come up when an app runs diagnostics with the Zoom Probe SDK: denied permissions or absent streams, undetected media devices, video diagnostics that do not render, network diagnostics that never finish, report fields that do not match what the app expects, and resources still in use once diagnostics end. Each has its symptoms and checks written out in one document, the Zoom plugin's "Probe SDK Common Issues" guide, kept at `partner-built/zoom-plugin/skills/probe-sdk/troubleshooting/common-issues.md` in the anthropics/knowledge-work-plugins repository on GitHub.